Most days, the Claude assistant inside an auction house's cataloguing tool describes furniture and paintings. For a single sale of antique clocks, the developer wants different instructions, and her first idea is to edit the assistant, run the job, and edit it back.

Claude Managed Agents has a cleaner route. An agent is the persistent object that defines the assistant, and in the Anthropic Go SDK its `Model`, `System` (the system prompt) and `Tools` are set on that object through `client.Beta.Agents.New`. A session is one run that refers to an existing agent. When one run needs another model, prompt or tool list, the session passes the `agent_with_overrides` form of `agent`.

The override applies to that session only. The clock sale gets its own instructions, and other sessions still use the configuration on the agent object. The session still needs the existing agent; overrides don't remove that first step.